# Troubleshooting: Claude Desktop on 3P keeps asking users to sign in to Google again

**Applies to:** Claude Desktop on 3P deployments that reach Google Cloud's Agent Platform (formerly Vertex AI) through in-app Google sign-in. In that approach, set up with the `inferenceVertexOAuth*` keys, people with Google Workspace or Cloud Identity accounts sign in with their Google account inside the app. It needs nothing on the device and gives each user an identity in Cloud Audit Logs.

**Symptom:** Users are repeatedly prompted to sign in again.

**Cause to check:** Your Google Workspace or Cloud Identity organization may enforce a Google Cloud session length of a few hours or less. Look in the Google Admin console under **Security > Google Cloud session control**. In-app Google sign-in stores a refresh token that is subject to this policy, and the app prompts for a new sign-in each time the token expires.

**Fix that keeps Google sign-in:** Mark your OAuth client as a trusted app exempt from reauthentication.

**Fixes that change the approach:** Three alternatives are available for short session policies.

- A service-account key. It uses one shared service account, so per-user audit identity is lost.
- Workforce Identity sign-in, where users sign in with a corporate identity from a third-party identity provider.
- The gateway provider, which applies when you already operate an LLM proxy. It is used instead of Google Cloud's Agent Platform as the app's provider: the Google Cloud credentials stay on the proxy, and Claude Desktop authenticates only to the proxy. Devices need no preparation, and per-user identity is then found at your gateway.